**Q: My guess is that passing an empty list for meetingInfo hides the meeting details in an embedded Zoom call. Am I right?**

You are. In Zoom Meeting SDK Component View, the web mode that embeds a meeting in a DOM element, `customize.meetingInfo` is an array of the meeting details to show, and setting it to `[]` hides the meeting info. The Embed Meetings guide in the Zoom plugin from Anthropic's knowledge-work-plugins repository shows both cases inside the `customize` object given to `client.init()`. Its setup example lists nine values, while its customization example uses the empty array.

```javascript
// Show these details
meetingInfo: ['topic', 'host', 'mn', 'pwd', 'telPwd', 'invite', 'participant', 'dc', 'enctype'],

// Hide meeting info
meetingInfo: [],
```